**Q: A coworker swears that @-mentioning a file in Claude Code cuts it off at 100 lines, that dotfiles never show up, and that PDFs are out. True?**

Your coworker is describing Claude Code before mid-July 2025; three releases changed those points. Version 1.0.53 (July 18, 2025) updated @-mention file truncation from 100 lines to 2000 lines, so truncation remained, at a much higher limit. Version 1.0.58 (July 23, 2025) added support for reading PDFs. Version 1.0.64 (July 30, 2025) added hidden files to both file search and @-mention suggestions. Someone who still sees the old behavior should run `claude --version`, because 1.0.64 is the first build that includes all three changes.